**Briefing: the Meshy plugin in the Claude marketplace**

Meshy is a plugin listed in the Claude marketplace. Its page is at claude.com/marketplace/plugins/meshy, where it carries the label "Anthropic verified". The listing describes the plugin in one sentence: "Generate 3D models, textures, and images, rig and animate characters, and prepare models for 3D printing with the Meshy AI API."

That sentence names three areas of work.

1. **Generation.** The plugin creates three kinds of asset: 3D models, textures and images. A texture, in 3D graphics, is the surface detail applied to a model to give it its appearance.
2. **Character work.** Meshy rigs characters and animates them. Rigging is the step of giving a character model a skeleton of controls so that it can be posed and moved, and animation is the movement itself.
3. **Print preparation.** The plugin also readies models for 3D printing.

All three areas share one service, the Meshy AI API. An API, or application programming interface, is the means by which one program requests work from another. According to the listing, this API is what the plugin uses whether the job is a new texture, an animated character or a model headed for a 3D printer.